**Tracing a Claude Code plugin command name back to its file**

The name `/my-plugin:db:migrate` reads as a path when a plugin uses the default command folder. The first segment is the plugin, `my-plugin`, the middle one comes from a subdirectory, `db`, and the last is the Markdown file's name. That leads to `commands/db/migrate.md`. With no subdirectory, Claude Code produces the two-part form `/<plugin>:<file>` from `commands/<file>.md`. An author who knows skill frontmatter can reuse it, because these command files take the same frontmatter.